`BetaManagedAgentsTextBlock` in C# and `BetaManagedAgentsTextBlockParam` in Go represent a beta Managed Agents text block, and neither needs `Type` set under Claude API version `2026-10-21`. In C# SDK v13, remove `Type = BetaManagedAgentsTextBlockType.Text`:

```csharp
new BetaManagedAgentsTextBlock { Text = "Hello Claude!" };
```

In Go SDK v2, remove `Type: anthropic.BetaManagedAgentsTextBlockTypeText`. The omitted field marshals as its one value:

```go
anthropic.BetaManagedAgentsTextBlockParam{
	Text: "Hello Claude!",
}
```